**Keeping an instruction or effort level in force past a summary**

Instructions and effort levels set by mid-conversation system messages lapse when those messages are summarized, so an application that still depends on them must repeat them. This applies to on-demand compaction in the Claude Messages API, a beta using the `compaction` parameter and the `compact-2026-09-04` header. Placement matters: the repeated setting goes immediately behind the first new `user` turn that follows the summary, and it stays in the conversation history for all later requests. The message that carries it uses `role: "system"`.